`"required"` and a named function are the two `tool_choice` settings that force a tool call, and in Claude's OpenAI SDK compatibility layer they return a 400 error on some Claude models. On those models, set `tool_choice` to `"auto"`. The restriction is specific to forcing: the related field `parallel_tool_calls` is fully supported by the layer.